**Can I flip the sort order halfway through a local transcript?**

Reading a transcript through the Claude Compliance API, I changed `order` on my third request and kept the token from the second. The token was copied exactly, yet it was refused.

**Answer:** An exact copy isn't sufficient here. On `GET /v1/compliance/apps/sessions/local/{session_id}/messages`, which returns messages from a session that ran on a user's machine, every `page` cursor is tied to the session and the `order` it was issued for. Using it with another sort order, or another session, returns a 400 `invalid_request_error`:

```text
The page parameter is not a valid cursor for this request.
```

Hold `session_id` and `order` constant while you follow `next_page` values, and store cursors together with the session and order they belong to.